Keeping the default Claude Code instructions and discarding them are both possible in the Claude Agent SDK for TypeScript. Adding to the defaults while leaving them in place is done through `systemPrompt` with `append`. Swapping them out completely, as the AskUserQuestion HTML previews demo does when it recasts Claude as a branding assistant, is the result of setting a custom `systemPrompt`.